**Q: I keep getting a "feedback is turned off" notice when I open the problem report in the Claude Code VS Code extension, but our admin says no policy blocks feedback. What else could cause it?**

Check your environment variables. With Claude Code v2.1.284 or later, setting either of these turns feedback off:

- `DISABLE_FEEDBACK_COMMAND`
- `CLAUDE_CODE_DISABLE_NONESSENTIAL_TRAFFIC`

One of the two is enough. When it is set, opening the report shows `Feedback is turned off by your organization's policy or this environment's settings.` and the report doesn't appear. The extension shows the same wording when an organization's policy disables product feedback, so the notice alone doesn't tell you which cause applies.